One failed tool run can lead to another request for the same tool. Imagine that a weather lookup in your Claude API application hits a network error and your code reports it. Claude might apologize to the user and explain that the weather service is unavailable, or it might try again with a fresh `tool_use` block. Since a repeat call is possible, put a limit on retries in the loop you write. Both outcomes can follow the same message: a `tool_result` block with `is_error` set to `true`.